Kwame's infrastructure team keeps automation scripts in Python, a deployment tool in Go and a log parser in Rust. He wants Claude Code to notice its own mistakes in all three before a build runs.

He needs three code intelligence plugins, since each one connects Claude Code to a language server for a single language. Each plugin depends on a binary that he installs on his machine first:

- Python uses `pyright-lsp`, with the `pyright-langserver` binary from the `pyright` package.
- Go uses `gopls-lsp`, with the `gopls` binary, installed with `go install`.
- Rust uses `rust-analyzer-lsp`, with the `rust-analyzer` binary, a rustup component.

With the binaries on his `PATH`, Kwame starts `claude` in a terminal and enters, for example, `/plugin install pyright-lsp@claude-plugins-official`, then repeats the command for the other two plugin names. The plugins have no effect in cloud sessions.